A podcast transcription service gets its identity tokens from Idira, and an administrator made them last two hours. Now the job that asks Claude to write episode summaries has its identity token refused when it tries to obtain API access.

Token lifetime is enough to cause this. With Workload Identity Federation, the workload exchanges a JWT-SVID (the short-lived JSON Web Token issued by Idira Secure Workload Access, or SWA) for an Anthropic access token. By default, Anthropic rejects JWT-SVIDs that last longer than 3600 seconds. A two-hour token lasts 7200 seconds, which is over that limit.

The fix is on the Idira side: set the SWA trust domain's `jwt.token_ttl` to `3600` seconds or less. Exactly `3600` is allowed. This setting is a prerequisite for federating an SWA trust domain to the Claude API.